**Reaching your privacy settings from a Claude Code session**

Pro, Max, and Ultra plan subscribers can get to their privacy settings from within Claude Code. They can look at the settings and change them, or receive a link that leads to the settings on claude.ai. The command for this is `/privacy-settings`, and it isn't available to users outside those three plans.